# Troubleshooting: objects stopped arriving in an EFS Cloud Storage bucket

**Applies to:** Enterprise Frontier Safeguards (EFS, in beta) workspaces with customer-owned storage, where Sealed Safety Data goes to a Google Cloud Storage bucket in your own account.

**Symptom:** No new objects appear under the bucket's `slab/` folder, where Sealed Safety Data arrives. Watching this folder is the way to notice a failure. Neither an email nor the bucket's status can be counted on to warn you.

**First action:** Tell your Anthropic account team as soon as you can, and start restoring the bucket.

**Deadline:** Anthropic retries a write that fails, for a limited time. Both figures below count from the request.

* Within about 46 hours, restore the bucket, and keep each workspace on it. Otherwise you can lose the data.
* By about 72 hours, Anthropic stops retrying and then deletes the data. Nobody can recover it, and it does not fall back to Anthropic-managed storage.

**Fix by cause:**

| What changed | What to do |
| --- | --- |
| Grants or settings | Apply the setup again with the same values, and check that the plan destroys nothing. |
| A custom role was deleted | Run `gcloud iam roles undelete` within 7 days. An apply does not bring the role back. |
| A key version was disabled | Run `gcloud kms keys versions enable`. If the version is scheduled for destruction, run `restore` first. |
| Anything else | Contact your Anthropic account team. |